**What outcomes can a batch request have in the Claude Ruby SDK?**

*I'm writing the handler for Claude API Message Batch results in Ruby. I've got success and failure covered. Is there anything else an individual request can come back as?*

There are four outcomes. Each entry yielded by `results_streaming` has a `result`, and its `type` is one of the Symbols `:succeeded`, `:errored`, `:canceled` or `:expired`. A `case` statement on `result.type` handles them:

```ruby
client.messages.batches.results_streaming(batch.id).each do |entry|
  result = entry.result
  case result.type
  when :succeeded
    puts "[#{entry.custom_id}] #{result.message.stop_reason}"
  when :errored
    puts "[#{entry.custom_id}] #{result.error.error.type}"
  else # :canceled or :expired
    puts "[#{entry.custom_id}] #{result.type}"
  end
end
```

Your current code misses `:canceled` and `:expired`, which the `else` branch catches here. Note the single "l" in `:canceled`.